`GET /v1/user_profiles/{user_profile_id}` is the Get User Profile endpoint of the Claude API. It fetches a single user profile, chosen by the ID placed in the URL path, so that you can check the details stored for it. A user profile is a record of an entity that a platform serves through the API, for example an end-user of the platform's product.

```bash
curl https://api.anthropic.com/v1/user_profiles/$USER_PROFILE_ID \
    -H 'anthropic-version: 2026-10-21' \
    -H "Authorization: Bearer $ANTHROPIC_API_KEY"
```